**What's the difference between scoping a Claude WIF rule to a GitHub repository and scoping it to a GitHub environment?**

Both use `subject_prefix`, the field in a Workload Identity Federation (WIF) rule that is matched against the `sub` claim of the GitHub Actions token. They differ in reach. The repository form shuts out the organization's other repositories:

```json
"subject_prefix": "repo:your-org/your-repo:*"
```

Its wildcard spans several event types, so pair it with a `ref` constraint under `claims`, and use it only when the rule needs that breadth. The environment form suits deploy jobs and matches runs for one deployment environment:

```json
"subject_prefix": "repo:your-org/your-repo:environment:production"
```

When you choose the second form, gate the `production` environment with required reviewers. That gate is configured in GitHub, separately from the Anthropic rule.